The founder of a small medical device company is an engineer by training, and the approval and oversight shorthand in her draft study plan means little to her. Her team produced the plan with Anthropic's clinical trial protocol skill, from the life-sciences GitHub repository, which includes example abbreviations for a protocol's Section 10.14.

In that example list, IND is Investigational New Drug, IDE is Investigational Device Exemption, and PMA is Premarket Approval. IFU means Instructions for Use. GCP stands for Good Clinical Practice and ICH for International Council for Harmonisation. IRB is Institutional Review Board, ICF is Informed Consent Form, and CFR is Code of Federal Regulations.

Step 4 of the skill directs Claude to include all abbreviations used in the protocol, in alphabetical order, so the founder can look for each term beside its full form in Section 10.14.